JSON Schema is one of the `input_schema` formats accepted by `tool()`, the decorator that defines MCP tools in Claude's Python Agent SDK. It is passed as a Python dict and is meant for complex validation:

```python
{
    "type": "object",
    "properties": {
        "text": {"type": "string"},
        "count": {"type": "integer", "minimum": 0},
    },
    "required": ["text"],
}
```

This schema declares a string `text`, which is listed in `required`, and an integer `count` with a minimum of 0, which is not.